**The `workspace` parent in the Notion API**

`workspace` is the Notion API parent type that marks a top-level object. The other four parent types carry an ID, while this one carries the value `true`. The notion-api skill's reference in Anthropic's claude-tag-plugins repository describes it as read-only, which means that objects cannot be created at the workspace level via the API.

```json
{"type": "workspace", "workspace": true}
```